**Q: Is there some report I should request from Anthropic listing who touched our S3 bucket and KMS key? We run Enterprise Frontier Safeguards on Claude Platform on AWS.**

The place to look is your own logs. AWS CloudTrail covers both resources used with Enterprise Frontier Safeguards (beta). For the Amazon S3 bucket, review `AssumeRole` calls into the IAM roles your setup created, using **Event history** in `us-east-2`; they should come from the Anthropic AWS account named in your setup file. For a customer-managed key, review the `Encrypt` or `Decrypt` calls; those from outside your team should show `userIdentity.invokedBy` as `aws-external-anthropic.amazonaws.com`.

Any caller that doesn't fit those patterns is a reason to contact your Anthropic account team.